**When the plugin-dev create-plugin workflow wraps up, what kind of report should I expect?**

Phase 8 of `/plugin-dev:create-plugin`, Anthropic's guided workflow for building Claude Code plugins, has Claude mark all todos complete and then write a summary in two parts. The first lists what was created: the plugin's name and purpose, the components (how many skills, agents and so on), the key files and their purposes, and the total file count and structure. The second gives next steps: testing recommendations, publishing to the marketplace if desired, and iteration based on usage. Claude may also suggest improvements, such as additional components, integration opportunities or testing strategies, but that step is optional.